**Repeating a Claude Tag channel setup request**

Asking the Claude beta API to set up a Slack channel that Claude Tag already has returns the existing channel, so the call can be sent again. It doesn't matter how the channel was first set up, whether by a previous request, through claude.ai, or when Claude was first used there. For a channel not yet set up, the call sets it up and responds with the channel and its identifier. The request is `POST /v1/organizations/claude_tag/slack_channels`, named Set Up Slack Channel.